**Two checks and one handler for Zoom Web SDK breakout code**

Creating breakout rooms can fail when a meeting does not support them, a user may already be in a room when the code tries to assign one, and different methods fail for different reasons. Each situation has a matching habit: verify support ahead of creating rooms, read the user's status ahead of assigning, and branch the error handler on whichever method raised the failure. These three habits make up the "Best Practices" list for Zoom Web SDK code in the breakout-rooms reference that ships with the Zoom plugin's meeting-sdk skill in anthropics/knowledge-work-plugins.